A two-person team behind a birdwatching journal app builds an inbox that shows review cases, opens one on click, and has a reply box. The developer searched for separate "list" and "get" permissions for these cases and found neither.

On Claude Platform on AWS, a single AWS IAM action covers both reads of compliance review cases. `RevealAccountComplianceReviewCases` authorizes the case list (`GET /v1/compliance/review/cases`) and an individual case (`GET /v1/compliance/review/cases/{id}`). The reply box is a different matter: answering a case with `POST /v1/compliance/review/cases/{id}/respond` needs `RespondToAccountComplianceReviewCase`.

A teammate who only reads gets `aws-external-anthropic:RevealAccountComplianceReviewCases`, which opens the list and individual cases together. The teammate who replies gets `aws-external-anthropic:RespondToAccountComplianceReviewCase` in addition. CloudTrail classifies all three routes as Management events, its type for control-plane operations.